"Found X wallets, Y existing rules (Z active), N sub-transactions in scope." That is the report Claude is told to give at the end of inventory when looking for rollup candidates in TRES Finance. The number N comes from `totalCount` on a sub-transaction query bounded by the analysis window:

```graphql
subTransaction(timestamp_Gte: $ts_Gte, timestamp_Lte: $ts_Lte) { totalCount }
```

An analysis of all history leaves out both timestamp arguments altogether. The procedure belongs to tres-rollup-rules, the TRES Finance plugin skill for Claude Code that proposes rules consolidating repetitive sub-transactions.